"Will this let someone delete our bucket?" asks an AWS administrator at a furniture-repair network, reviewing a policy request for the team's diagnosis chatbot. One requested permission has the word "deregister" in it, and he hesitates to approve it.

The action is `DeregisterAccountExternalStorage`, an `aws-external-anthropic` IAM action on Claude Platform on AWS. It allows deleting a storage destination, which is what you create when you connect your bucket for Enterprise Frontier Safeguards (EFS, in beta). Deleting the destination doesn't delete your S3 bucket.

In a custom policy, allow the action on `Resource: "*"`, even if the "IAM actions for Claude Platform on AWS" page doesn't list it. One limit applies: once a workspace uses the bucket, the bucket is tied to that organization and you can't delete its storage destination. Treat that tie as permanent.